**Q: I'm setting up my first Zoom meeting app on Android with the Zoom plugin for Claude. I assume the signing key and the signing secret both come from the same place in Zoom Marketplace. Is that right?**

Yes. The Android Meeting SDK reference in the Zoom plugin (in Anthropic's knowledge-work-plugins repository) gives one location for both values: Zoom Marketplace -> Meeting SDK app -> App Credentials. `ZOOM_SDK_KEY` holds the SDK signing identity, and `ZOOM_SDK_SECRET` holds the server-side signing secret. The reference marks both variables as required. It also says that signatures should be generated server-side only, so the Android client should not be the one holding the secret.